# Briefing: Two TRES Finance Reference Reports

**Scope.** The tres-report-advisor skill in the TRES Finance plugin for Claude Code keeps a catalog of TRES reports. Two entries in its Reference Reports category cover prices and wallets.

**Asset Fiat Values.** This report, API type `DAILY_ASSET_PRICING`, lists asset prices at hourly granularity. One export covers a single 24-hour period, so pricing for several days requires several exports. Its only tab, raw_data, has 9 columns: Asset Class, Asset Name, Asset Symbol, Asset Address, Platform, Price, Currency, Price Source and Datetime. When Price Source reads "manual", a user overrode that price. Listed uses are checking prices against external sources, investigating discrepancies in fiat values, comparing prices across platforms, and supplying audit evidence of the exact pricing used.

**Organization Wallets.** The catalog calls this report, API type `INTERNAL_ACCOUNTS`, the single source of truth for the wallet inventory. It also shows when each wallet was added to TRES. A single raw_data tab holds 11 columns, among them Wallet Name, Wallet Address, Platform(s), Status, Type, Total Fiat Value ($), Added Date, Tags and Is Active. The report supports audit preparation by giving evidence of monitored addresses, and it is also used for wallet registry review, compliance documentation and onboarding verification.

**Related reports.** For balances per wallet, the catalog points from Organization Wallets to Asset Balances. Asset Fiat Values is linked to Asset Balances as well, for current pricing per holding, and to Revaluation for fair value pricing.